A sports-statistics startup has not yet picked a cloud provider for the bucket behind its match-recap writer, and an engineer wants to know what letting Anthropic in looks like on each. The feature is customer-owned storage under Enterprise Frontier Safeguards (EFS, in beta), which keeps workspace data in the customer's own cloud account. With Amazon S3, the engineer creates roles, and those roles are what give Anthropic access to the bucket. With Google Cloud Storage there are two pieces, custom roles and grants to Anthropic's accounts, and the access comes from the grants. On either provider, the engineer also creates the bucket and the encryption key that encrypts it, and the startup can later remove Anthropic's access.